After merging two spreadsheets, a data analyst named Leila has 140 session IDs from her research agent, some appearing twice. She wants those conversations used to reorganize the agent's memory store.

The Claude API does this with a dream, an asynchronous job created by `POST /v1/dreams` (beta, with `dreaming-2026-04-21` in the `anthropic-beta` header; the Dreams API is in research preview). The dream reads the transcripts of the sessions named in its `sessions` input:

```json
{"type": "sessions", "session_ids": ["sesn_..."]}
```

The `session_ids` array takes 1 to 100 IDs with no duplicates, so Leila must remove the repeats and send no more than 100 in one dream. Each session must be in the same workspace as the dream. Responses list the IDs in sorted order, so a check that compares the response with her list shouldn't expect her original ordering.